**Is there a way to see what Claude Code is doing live, outside the chat window?**

Yes, you can follow the session's transcript file. Claude Code logs tool calls and responses to a transcript without any setup, and the transcript is a JSONL file holding the full session history. Anthropic's December 11, 2025 article on configuring Claude Code hooks suggests tailing that file to watch Claude work in real time:

```
tail -f /path/to/transcript.jsonl | jq .
```

Replace the path with the location of your own session's file. To find it, use a hook, which is a shell command that Claude Code runs automatically when a chosen event occurs. Every hook receives a `transcript_path` field pointing to the file, so a SessionStart hook can log where each transcript lives.